The store directory under `/mnt/memory/` is where a self-hosted Claude Managed Agents (beta) worker mounts a memory store for a session. If the worker is killed before teardown, that directory stays behind, and any memory edits that had not synced are lost. On a long-lived host, remove the leftover directory before the next session that attaches the same store. A sandbox used for a single session and then thrown away requires no such cleanup.